`"auto"` is the `tool_choice` value to use on Claude models that refuse forced tool calls in the OpenAI SDK compatibility layer for the Claude API. The layer supports `tool_choice` with limits. On some models, forcing a call returns a 400 error, whether the request does it with `"required"` or by naming a specific function.